Running a legal matter from beginning to end, across jurisdictions and languages, is the purpose stated for one of the products on the Claude Marketplace. That product is Legora, which the marketplace labels "Legal work platform" and "Powered by Claude." The statement that users can handle matters end to end comes from Legora's own marketplace listing.